**Q: The `anthropic_models` Terraform data source shows web search as supported for my model. So any version of the web search tool will work with it, right?**

Not necessarily. In the Anthropic Terraform provider, `items.capabilities.server_tools.web_search` holds a read-only Boolean `supported` that is true when the model supports at least one version of the web search tool, which may not be every version. The same rule applies to `items.capabilities.server_tools.code_execution`: its `supported` is true when the model supports at least one version of the code execution tool.

Each of these two attributes contains only that Boolean. A true value therefore tells you that some version of the tool works with the model, without confirming the particular version you plan to use.